**RBAC Role endpoints (Claude API, beta)**

List RBAC Roles, Get RBAC Role and List RBAC Role Permissions are three GET calls among the Claude API's beta Organization endpoints. The first returns the RBAC (role-based access control) Roles in the organization, the second retrieves one role by ID, and the third lists the permissions that a given role grants.

```
GET /v1/organizations/rbac_roles
GET /v1/organizations/rbac_roles/{rbac_role_id}
GET /v1/organizations/rbac_roles/{rbac_role_id}/permissions
```